**Check `managed-settings.json` before updating a runner**

To avoid unwanted charges on their cloud bill, operators should remove any cloud provider or sign-in command they don't want from `managed-settings.json` ahead of the update to Claude Code 2.1.340. From that version, sessions use whatever provider and sign-in command the file holds, a change marked as breaking. Files the orchestrator wrote to `--debug-dir` also no longer outlast it, since it deletes them on exit. Both changes apply to the self-hosted runner.